No software command can put a Cardputer, Cardputer-Adv or CoreS3 into download mode (its ROM bootloader). These native-USB ESP32-S3 boards have no DTR/RTS bridge, so a person must hold GPIO0 low across a reset pulse with the BtnG0 and BtnRST hardware buttons. Trying `esptool --before default_reset` or toggling DTR/RTS in pyserial does nothing, since the pins aren't wired to EN, and it merely hides the prompt the user needs to see. That explanation, and the instruction to Claude not to automate the step, come from the m5-onboard skill in Anthropic's cwc-makers plugin.